**Q: While reading the types for the Claude Messages API, I got the impression that I can identify a container with just a string instead of building an object. Is that allowed?**

Yes, a string is one of the two accepted forms. The type involved is `MessageCreateParamsContainer`, which is a container identifier for reuse across requests. The API reference defines it as a union:

```
MessageCreateParamsContainer = ContainerParams or string
```

You can therefore supply either a `ContainerParams` object or a plain string. In both forms the value has the same purpose, which is to identify a container so that it can be reused from one request to another.